A policy writer keeps a Claude project whose instructions call for one-page briefs in plain language. After he moves to a new laptop, the project shows up under Projects, yet Claude's drafts ignore those rules, and he begins retyping them into every message.

Retyping is unnecessary. In Claude Desktop connected to Claude for Government, you can move your data by exporting a zip file on the old computer and importing it on the new one, if your organization allows it. After that import, Claude won't follow imported project instructions until you accept them. The fix is to accept the instructions for his imported project, and to do the same for any other imported project whose instructions he wants Claude to follow.